Every Monday a sales operations lead builds a pipeline report and a leadership deck by noon, and the numbers in the two sometimes drift apart.

Anthropic used this kind of weekly report to illustrate the unified Claude, announced September 16, 2026, which merged Claude Cowork and chat. In its scenario the user asks what moved in the pipeline, then adds: "Write it the way we always do, flag anything that slipped, and put the highlights in five slides for the leadership meeting." Progress can be checked from a phone on the way to the office. The doc and slides come out of one conversation, so the slides already match the report. The user fixes a line, leaves Claude a comment on a slide, and shares it. Scheduled for every Monday, the report gets started by Claude without being asked.